# Briefing: What Each Entry in `anthropic_beta_environments.items` Tells You

**Subject.** The `anthropic_beta_environments` data source, part of the Anthropic Terraform provider, returns a list called `items`. Each entry describes one environment through read-only attributes: `archived_at`, `config`, `created_at`, `description`, `id`, `metadata`, `name`, `scope` and `updated_at`.

**Identity.** The `id` string is the environment identifier and looks like `env_...`. The `name` string is the human-readable name for the same environment.

**User-provided information.** Two attributes hold values supplied by the user. The `description` string is null when no description was set. The `metadata` attribute is a Map of String made up of key-value pairs.

**Visibility.** The `scope` string states who can see the environment, and it has exactly two available values. An environment with scope "organization" is visible to all accounts. One with scope "account" is visible only to the account that owns it.

**Time.** Three strings are RFC 3339 timestamps. The moment of creation is in `created_at`, the most recent update is in `updated_at`, and the moment of archiving is in `archived_at`. An environment that has not been archived has a null `archived_at`.

**Nulls to expect.** Configuration that reads these entries should allow for a null `description`, which means the description is unset, and a null `archived_at`, which means the environment is not archived.

**Configuration.** The remaining attribute, `config`, is a nested object describing the environment's configuration.